# How to stage a repository, skills and tools for a self-hosted Managed Agents session

This procedure fills the working directory of a Claude Managed Agents (beta) session whose tools run in your own container. It uses the Python SDK.

**Step 1. Create the environment.**

```python
import anthropic

client = anthropic.Anthropic()

environment = client.beta.environments.create(
    name="self-hosted", config={"type": "self_hosted"}
)
```

**Step 2. Leave `file` and `github_repository` resources off the session.** Anthropic mounts those into the container only when the environment is `cloud`. Against a self-hosted environment the request fails with a 400: "Environment env_... is a self-hosted environment. `resources` are not supported with self-hosted environments." The single resource type that self-hosted environments accept is `memory_store`.

**Step 3. Describe the inputs in metadata.** Put pointers, such as a repository location or a file's storage path, in `sessions.create(metadata={...})`.

**Step 4. Fetch before dispatch.** Your orchestrator, meaning your code that prepares the sandbox, reads those pointers and clones the repository or downloads the files before it hands the work over for execution.

**Step 5. Let the worker pull skills.** A `cloud` environment downloads the agent's skills automatically. When self-hosting, `EnvironmentWorker` or `AgentToolContext` fetches them into `{workdir}/skills/`. The fetch requires both a `client` and a `session_id`.

**Step 6. Confirm who provides the built-in tools.** In `cloud` they arrive via `agent_toolset_20260401`. Here they come from your worker: the default set of `EnvironmentWorker`, `beta_agent_toolset(env)`, or the fixed set built into the `ant` CLI.